Before writing an integration that labels claude.ai projects with cost codes, a Claude Enterprise team has to know whether its organization qualifies. The beta Admin API for project tags, which sets the labels that group usage and cost in reports, is open to eligible Claude Enterprise organizations only. Eligibility is answered in the Claude Help Center at support.claude.com, and the article to look for is titled "Track spend by cost code with project tags".